`targetRevision` in the Argo CD `source` block pins the Claude Enterprise MCP tunnel chart on Argo CD 3.1 or later. It should hold the chart digest that you verified, next to an `oci://` `repoURL` and `path: .`. If the field holds a version, Argo CD deploys whichever chart the registry serves.

```yaml
source:
  repoURL: oci://us-docker.pkg.dev/anthropic-public-registry/charts/tunnel
  path: .
  targetRevision: <chart-digest>
```